**`require_loaded_settings` in the Claude apps gateway**

`require_loaded_settings: true` makes the Claude apps gateway reject most programs other than Claude Code. It sits beside `policies` in the `managed` section of `gateway.yaml`:

```yaml
managed:
  require_loaded_settings: true
  policies:
    - match: {}
      cli:
        env:
          CLAUDE_CODE_GATEWAY_HINT_HEADERS: "1"
```

Claude Code sends a header after it has loaded your managed settings, and model requests without that header get a `403` response. A program that copies the header still gets through. The setting needs at least one policy with Claude Code settings, and every gateway replica must run Claude Code v2.1.340 or later.